**Q: I pay for Claude Pro and want to try building something with the API. Where do I claim my monthly credits?**

Pro doesn't include them, so there's nothing to claim on your current plan. Monthly API credits for the Claude Platform are limited to Max, Ultra, and Team plans, including discounted Team plans. Free and Enterprise plans are excluded along with Pro.

The eligible plans give $100 a month on Max and $200 on Ultra. Team provides $20 per Standard seat and $100 per Premium seat, pooled and capped at $500 a month. If you switch, new subscribers can claim after seven days on an eligible plan, by linking a Claude Console organization from the billing settings on claude.ai.